Someone who can't send a typed message on claude.ai after an attachment was refused might need to remove that file first; the file itself isn't sent. The explanation they usually see after a deny starts with text from the organization's AI security server and ends with the custom blocked prompt message, although a general error or nothing can appear on some screens and older app versions. In Inference hooks file checks (beta, Claude Enterprise), the server's portion is the `deny_reason`.